**Refusals, fallback, and fallback credit on Claude Platform**

Claude Platform groups three related topics in its "Refusals and fallback reference": refusals, fallback, and fallback credit. For each one, the reference lists fields, rules, and limits. It is a lookup resource. A separate guide, "Refusals and fallback," explains what refusals and fallback are and how to handle them.

A refusal is a kind of response, and it has its own defined fields. The documentation on refusal responses describes those fields, says when a refusal arrives, and covers how one shows in four settings: batches, threads, compaction, and Managed Agents.

Refusals also have a refusal category. Every value of the category covers a certain scope, is returned by certain models, and comes with documented handling. A developer who sees a category value can therefore look up what it covers, which models return it, and what to do about it.

Fallback is what happens when another model takes over the refused request. The models that are able to do this are called fallback models. Their documentation answers two questions: which models qualify, and what to change in the request once one of them takes over.

The third topic, fallback credit, is redeemed with a credit token. The redemption rules say when a refusal has such a token, what a retry must match, and how each mode and platform handles it.